**Q: We're cleaning up after a project, and there's an old webhook endpoint in our Claude organization that nobody uses anymore. I'm guessing I just send DELETE to the URL with its ID?**

Yes, that's the call. The Claude API's beta organization Webhooks API deletes an organization webhook endpoint through the Delete Organization Webhook Endpoint operation:

```
DELETE /v1/organizations/webhooks/{webhook_endpoint_id}
```

Put the old endpoint's ID in place of `{webhook_endpoint_id}`. The same path serves GET for retrieving the endpoint and POST for updating it, so the DELETE method is what makes the request a deletion. To review the organization's endpoints first, `GET /v1/organizations/webhooks` lists them.